Why does the opening request of a board-game rules assistant fail to build? Its Java developer sends a long rulebook to Claude with every question, wants insight into how that block is being cached, and has switched on cache diagnostics. A conversation's first turn has no earlier response to point at, so the developer passed a plain `null` as the previous message id, and the compiler called the method ambiguous.

Cache diagnostics is a non-beta feature of the Anthropic Java SDK, used on `client.messages()`. The null value is right for the first turn, but it needs a cast. Without one, the `previousMessageId` call is ambiguous. Casting to `String` settles it:

```java
.diagnostics(DiagnosticsParam.builder().previousMessageId((String) null).build())
```

Later turns replace the null with the earlier response's id through `.previousMessageId(previous.id())`. The rulebook block itself is marked for caching with `CacheControlEphemeral`.